**Which part of the plan to open**

Priya designs interfaces and cares about what users will see. Her colleague Tom looks after the database and cares about how things are stored. Both have been handed the same plan and want to know where to look.

On a page produced by html-plan, a community plugin for Claude, the plan is a tree of claims, and the three levels under its Title divide the work:

- Level 1 answers "What can someone now do or see?" and is shown as a UI mockup or a state machine.
- Level 2 answers "How does that work?" and is shown as a call stack, a schema or a snippet.
- Level 3 answers "Where?" and is shown as the code.

Priya reads level 1 for the mockup. Tom opens level 2 to check a schema, then level 3 for the code itself.